Halfway through configuring a smart home, an automation agent finds two devices both named "Hall light" and needs the owner to pick one. Later it must show an exact configuration snippet to paste into a hub. A summarized progress note can't carry wording that has to be exact.

For Claude Sonnet 5.5, the fit is a tool whose job is to send the user a message. The model calls it when exact text must reach the user partway through a long turn, such as a code snippet or a question it needs answered. The prompt should tell the model to use this tool only for that kind of content.

Timing matters too. Declare the tool in the session's first request, so the `tools` list (`Tools` in the C# and Go SDKs) doesn't change later in the session.